The `sequence-load` skill in the Apollo plugin for Claude Code and Cowork works through eight steps to load leads into an Apollo.io outreach sequence. It parses the input, finds the sequence and gets the email account to send from. Next it finds matching people, enriches them and creates contacts, then adds those contacts to the sequence. The last two steps confirm the enrollment and offer the user next actions.